**The code execution runtime at a glance**

The code execution tool's runtime is a secure container in which Claude runs Bash commands and manipulates files during a Claude API request, with a higher focus on Python. It is Linux-based, uses the x86_64 (AMD64) architecture and runs Python 3.11. Its resources are limited to 5 GiB of RAM, 5 GiB of workspace storage and 1 CPU.